**Q: Which chart libraries and versions does the S&P Global earnings preview template pull in, and from where?**

The report template for the earnings-preview-beta skill, in the S&P Global plugin of anthropics/financial-services, loads two scripts from the jsDelivr CDN: Chart.js 4.4.7 (the `chart.umd.min.js` build) and chartjs-plugin-annotation 3.1.0. Both versions are pinned in the URL. Each script tag also carries a sha384 `integrity` hash and the attribute `crossorigin="anonymous"`:

```html
<script src="https://cdn.jsdelivr.net/npm/chart.js@4.4.7/dist/chart.umd.min.js" integrity="sha384-vsrfeLOOY6KuIYKDlmVH5UiBmgIdB1oEf7p01YgWHuqmOHfZr374+odEv96n9tNC" crossorigin="anonymous"></script>
<script src="https://cdn.jsdelivr.net/npm/chartjs-plugin-annotation@3.1.0/dist/chartjs-plugin-annotation.min.js" integrity="sha384-3N9GHhCtN3CQef6tNfqgZlv7sQLYIkcChN+uaTZ7xVdzKYp/SjBNPxa92+hM7EAY" crossorigin="anonymous"></script>
```

These two tags sit in the document's `<head>`, just before the embedded styles.